While documenting a lookup function for a bike shop's chat agent, Tomás wants to show what an order number looks like. The quickest way is to copy one from yesterday's sales and paste it in as a sample.

The tool spec template in Anthropic's single-agent-loop-kit, `skill/templates/tool_spec.md`, warns against that. Under the field for the description that the agent sees, it says: "Do not use a real id as an example here or in the inputs." The reason follows directly: "The agent can quote it to a user." The warning covers both places, the tool's description and its inputs table.

The template's alternative is to describe the format instead. Tomás leaves yesterday's order number out and writes in words how his shop's order numbers are built, such as their length and the kinds of characters they contain.